**What's a good first thing to try in Claude Cowork? Should I make some dummy files to test with?**

Skip the dummy files, because Cowork is only as useful as the context it has. Point Claude at a folder with real work, such as a client account or a deliverable in progress. If you'd rather not use the live folder yet, copy its contents into a new folder. Connect one app, then ask for a brief:

```
Take a look at everything in this folder and write me a brief on what you've learned — what's in the folder, how the documents relate to one another, any surprising insights, or other information you think would be pertinent to share.
```

Check the brief against what you know: what Claude caught, missed, or got wrong.